**Troubleshooting: LlamaIndex `RouterQueryEngine` with Claude in Python**

`RouterQueryEngine` passes each question to one of several query engine tools. The fixes below come from the Claude Cookbook notebook "RouterQuery engine" (March 1, 2024).

**Symptom: async queries conflict with the event loop in Jupyter.**

The notebook builds two query engines, one from a `SummaryIndex` and one from a `VectorStoreIndex`. The summary engine is created with `use_async=True` and `response_mode="tree_summarize"`, whereas the vector engine takes no arguments:

```python
summary_query_engine = summary_index.as_query_engine(
    response_mode="tree_summarize",
    use_async=True,
)
vector_query_engine = vector_index.as_query_engine()
```

Jupyter already has an event loop running, so launching another for async queries produces nested loops, and these are normally not allowed. Run the following first:

```python
import nest_asyncio
nest_asyncio.apply()
```

Only Jupyter notebooks need this workaround.

**Symptom: you cannot tell which tool the router picked.**

Set Python's root logger to `INFO`, clear its existing handlers and send its output to `sys.stdout`:

```python
import logging
import sys

logger = logging.getLogger()
logger.setLevel(logging.INFO)
logger.handlers = []
handler = logging.StreamHandler(sys.stdout)
handler.setLevel(logging.INFO)
logger.addHandler(handler)
```

With this in place, a query prints a line that begins "Selecting query engine N", where N is the number of the chosen engine, followed by the reason for the choice.

**Symptom: two HTTP requests appear for one question.**

That matches the notebook's recorded output. Both of its test queries logged one POST to `https://api.anthropic.com/v1/messages` ahead of the selection line and a second POST after it.